# Questions and answers: the `fallbacks` beta for Claude Fable 5.2

**What does the parameter do?**
On the Claude API, `fallbacks` names what should take over when `claude-fable-5-2` declines a request on policy grounds. The API performs the retry server-side, in the original call. In the Python SDK it is passed to `client.beta.messages.create` together with a value in `betas`.

**Which beta value do I send?**
That depends on the shape of the parameter.

| Form | `server-side-fallback-2026-06-01` | `server-side-fallback-2026-07-01` |
|---|---|---|
| Array, such as `fallbacks=[{"model": "claude-opus-4-8"}]` | Accepted | Accepted |
| Scalar, `fallbacks: "default"` | Not sufficient | Required |

The `server-side-fallback-2026-07-01` value covers both forms. A `server-side-fallback-*` value with any date other than these two is answered with a 400.

**Does a fallback guarantee an answer?**
No. If the final response still shows `stop_reason: "refusal"`, the requested model and all of its fallbacks said no. For that reason, a check for whether a fallback served the turn should look at both the usage iterations and the stop reason. Here `response` is the result of the beta call:

```python
fallback_ran = any(
    entry.type == "fallback_message" for entry in response.usage.iterations or []
)
if fallback_ran and response.stop_reason != "refusal":
    print(f"Served by {response.model}")
```

**My application runs on Vertex AI. Can I use it?**
The server-side parameter is unavailable there, and the same holds for Amazon Bedrock and Microsoft Foundry. Claude Platform on AWS is not listed as supporting it either. On these platforms, register the client-side `BetaRefusalFallbackMiddleware` on your SDK client as the replacement.